A webhook endpoint read through the Anthropic Terraform provider carries nine read-only attributes. Identity and labels are in `id`, `name` and `description`. Delivery details are in `url` and `enabled_events`. Status is in `state` and `disabled_reason`, and timestamps are in `created_at` and `updated_at`. Together they make up the nested schema of every entry in `items`, the list exposed by the `anthropic_beta_organization_webhooks` data source.